A woman who runs a small bakery has asked Claude to build a one-page menu in HTML for a weekend market. The page looks right in the conversation, and now she wants to text it to regular customers as an ordinary web link.

Send, a plugin listed in the Claude marketplace on claude.com, is made for this step. Its listing says that any HTML created in Claude can be published by Send as a sharable link, and its tagline puts it in two sentences: "Create HTML in Claude. Share it with Send."

To use it, she adds the plugin with the "Add to Claude" button on its marketplace page. She creates the menu as HTML in Claude, and Send publishes it, which gives her a link to pass along.